Claude's computer use tool is client-side: Claude requests an action, and your application carries out each call in an environment under your control. Screenshots and files are captured and kept in that environment, and Anthropic does not store them. The tool is eligible for zero data retention (ZDR), although restrictions apply to the models that Anthropic designates as Covered Models.